**Just give me a curl one-liner for daily artifact stats from the Claude API.**

This request to the Get Artifact Activity endpoint reports artifact creation for 1 September 2026 (UTC), split by MIME type and by whether the artifacts were shared:

```bash
curl -G https://api.anthropic.com/v1/organizations/analytics/artifacts \
    -H 'anthropic-version: 2026-10-21' \
    -H "Authorization: Bearer $ANTHROPIC_API_KEY" \
    -d 'date=2026-09-01'
```

Set `ANTHROPIC_API_KEY` to a key that has the `read:analytics` scope, and change the `date` value to another YYYY-MM-DD day, 2026-01-01 or later. The command has four parts: `-G` with the URL, the version header, the bearer token header, and the `date` parameter. Data typically lags by one day, so today's date may be rejected.